Filtering a Claude Code cloud session's telemetry down to one organization or one session needs no additional variables once OpenTelemetry export is on. Each metric and event already carries Claude Code's standard attributes by default. For the organization, filter on `organization.id`. For the session, the data holds both `session.id` and `ccr.session.id`, and the second is the one to use when distinguishing cloud sessions.